On Monday a help desk lead at a publishing house gets a few tickets: the Claude add-in in Word logged people out unexpectedly. The week before, the admin team had finished moving Claude for M365's Amazon Bedrock access (Bedrock direct path) from Anthropic's Microsoft Entra application to the company's own.

The log-outs are expected. The migration ends with removing Anthropic's application ID from the AWS identity provider's client ID list and from the role's trust policy, and that removal should happen only after the new manifests reach users. Once the ID is gone, the add-in logs out any user whose connection still renews through Anthropic's application, at that user's next renewal. Each affected person signs in again, now through the company's application. The help desk should mention that logging out deletes saved Claude for Outlook conversations and writing style.